The "Recommended Endpoint Split" in the Zoom plugin's Cobrowse "Two Roles Pattern" guide divides a Zoom Cobrowse backend into four endpoints:

- `POST /api/customer/start` creates the session, the customer token and the PIN.
- `POST /api/agent/connect` validates the PIN and issues the agent token.
- `POST /api/session/revoke` ends the session.
- `GET /api/session/list` gives operational visibility.

The customer token belongs to the role `role_type=1`, and the agent token belongs to the role `role_type=2`.